To show someone else that they completed the course, a learner can share a verifiable link to the completion badge earned in AI Fluency for Builders on Claude Academy. The link is shared from the learner's account, which is also the place to view the badge. Both options become available once the final quiz, with its 80% passing score, has been passed.